Esports brackets redraw whenever a match ends. A tournament organiser's agent on `claude-sonnet-5-6` sometimes targets an element tag from before the redraw, and the executor, finding nothing, skips the click and reports success.

That hides the problem. In the browser use tool (`browser_toolset_20260801`), the mapping from references (tags such as `ref_3` from `read_page` or `find`) to page nodes lives in the application. The Claude API has no means of detecting a stale or unknown one, so the executor has to say so with an error result:

```json
{
  "type": "tool_result",
  "tool_use_id": "toolu_01D7FLrfh4GYq7yT1ULFeyMV",
  "toolset_name": "browser",
  "is_error": true,
  "content": "Error: ref_3 is stale or not found on the current page. Re-read the page to get fresh references."
}
```

Claude Sonnet 5.6 then reads the page again and gets fresh references. Any later calls in the same turn are skipped and answered with the batch halt text.